Claude Platform's command-line tool, `ant`, serves three kinds of caller: a person at an interactive terminal, a script or automated job, and Claude Code. Its `ant apply` subcommand (CLI version 1.30.0 or later), which creates and updates Claude API resources from files, shows how scripted use differs from interactive use. At a terminal it prints a plan and waits for approval. A script has no terminal to answer from, so it passes `--yes` to apply without confirmation, or `--dry-run` to print the plan only:

```bash
ant apply --yes .
ant apply --dry-run .
```

The `--dry-run` form exits 0 even when the plan is blocked.